Cyera, Doppel, Runlayer, and Tines 3B each have a Claude Marketplace listing. By those listings, Cyera secures AI agents from the data layer up, and Doppel is an agentic social engineering defense platform that stops phishing against people and AI agents before it becomes a breach. Runlayer is listed as discovering, securing, and managing AI clients across an enterprise. Tines 3B's listing says it builds, deploys, and operationalizes AI software securely, with enterprise-wide visibility and control.